Zoom Cobrowse annotation tools let a support agent guide a customer visually while viewing the customer's browser. The co-browsing guide in the partner-built Zoom plugin (anthropics/knowledge-work-plugins) describes three of them. The pen tool highlights form fields. The rectangle marks out important sections of the page. The pointer directs the customer's attention to specific elements.